**I'm on an older release of the Anthropic TypeScript SDK and want to move to version 1. I figured the upgrade steps would be somewhere in the GitHub repo, but the migration page there is basically one line. Am I missing something?**

You aren't missing anything. The migration page in the anthropics/anthropic-sdk-typescript repository has no upgrade steps of its own, and all it does is point you to another location. The instructions for upgrading to version 1 of the Anthropic TypeScript SDK are in the migration guide published in the Claude API docs. Open that guide in the Claude API docs and follow it to move your project to version 1.